**Q: In Claude for Financial Advisors, how do vendor-specific instructions get picked up when the plugin queries a connected system?**

Two components look them up at read time. `source-extract`, which makes the plugin's reads of a connected system, lists `providers/` before its first call and then reads the folder for the system it was sent to. `research-read`, which searches a connected research platform for the topics a skill hands it, does the same for that platform. The `providers/` directory in Anthropic's plugin has one folder per provider, named as the connector is keyed in `.mcp.json`, and its files cover what is particular to asking that provider's system, such as how to word a question.